Don't save after each choice when enabling Enterprise Frontier Safeguards (beta) on a Claude Platform on AWS workspace. Work through the sequence in one visit: change the view from **Organization** to the target workspace, pick the EFS card, choose your storage, and add a key of your own if you want one. Only after that do you save, and you do it once. All of these steps take place on the Claude Console's Data retention page.